**Auditing with the Plugins API**

The Plugins API holds a Claude Enterprise organization's plugins and plugin marketplaces, and it sits in the Admin API, outside the Compliance API. A Compliance Access Key with `read:compliance_org_data` may still call its read endpoints while the Compliance API is on. The key can list and retrieve plugins, plugin versions and marketplaces, download a version's files, and list a plugin's installation settings and shares. Such calls are counted against the Admin API's rate limits, leaving the Compliance API's limits out of it.